**Practice exercises with answers: tuning Claude Opus 5 agents**

**1. A TypeScript Claude Agent SDK harness needs hard limits on subagents, the helper agents that Claude Opus 5 launches. Name the controls.**
The environment variables `CLAUDE_CODE_MAX_SUBAGENT_SPAWN_DEPTH` and `CLAUDE_CODE_MAX_CONCURRENT_SUBAGENTS` cap depth and concurrency. The `maxBudgetUsd` option, the TypeScript name for `max_budget_usd`, caps spend. Claude Code and any pinned SDK need updating first, because older Claude Code versions don't have these caps.

**2. Which job should go to a subagent: a wide multi-file investigation, or a lookup that takes three tool calls?**
The investigation, since it is large, independent and parallelizable. Claude Opus 5 delegates more readily than prior models, and delegating small tasks multiplies cost and time. Prompt guidance or deterministic caps on launches keep this in check; the guidance should also ask for one subagent when one suffices.

**3. A prompt ends with "use a subagent to verify" and "re-verify before responding." Keep or cut?**
Cut both. Claude Opus 5 already checks its work and fixes its mistakes, so these lines cause over-verification and add cost without improving results.

**4. Users see frequent notes about trivial earlier slips. Supply a prompt.**

```text
Only correct an earlier statement when the error would change the user's code, conclusions, or decisions. State corrections plainly and briefly, then continue the task. For slips that change nothing for the user, make the fix and move on without noting it.
```

Claude Opus 5 narrates corrections more than prior models do, and this limits them to ones that matter.

**5. An integration must keep thinking disabled on Claude Opus 5. What should one instruction contain to mitigate tool calls written as text and leaked XML tags?**
It needs three parts: permission for a brief sentence before using a tool, "If no tool can express what the user asked for, say so instead of guessing," and "Do not include internal or system XML tags in your response."